**Checking how many tokens were cached**

After sending a first Claude API request with `cache_control` on a content block, a developer can see the number of tokens that were stored for later reuse by inspecting the response's usage stats. In the Claude Cookbook prompt caching tutorial (August 14, 2024, `claude-sonnet-4-5`), that count was 187,347. The field holding it is `cache_creation_input_tokens`, which this Python line reads with a fallback of 0:

```python
# response comes from client.messages.create(...)
getattr(response.usage, 'cache_creation_input_tokens', 0)
```